The MoSPI MCP server, listed in the Claude marketplace for access to India's official government statistics, provides four tools. Each tool name begins with a step number, running from one to four:

- `step1_know_about_mospi_api`
- `step2_get_indicators`
- `step3_get_metadata`
- `step4_get_data`

MoSPI is the abbreviation for the Ministry of Statistics and Programme Implementation, Government of India.